A language school's developer has a Zoom app that streams ordinary meetings, and she wants to reuse its credentials for a new product built on the Zoom Video SDK. According to the Zoom plugin's RTMS webhooks reference, in Anthropic's knowledge-work-plugins repository, the two setups differ in credentials and in app type.

RTMS for the Video SDK authenticates with the SDK Key/Secret, not with an OAuth Client ID/Secret. It also requires a Video SDK App in Zoom Marketplace, and a General App does not serve for this. She therefore needs a Video SDK App and its key and secret for the new product. The differences in protocol stop at the connection: once connected, the WebSocket protocol is identical to the one used for meetings, so her knowledge of the meeting protocol carries over.